**No device list required**

A sales rep's backpack vanishes at a trade fair, with a laptop and a phone inside. The developer at his bicycle-parts company starts digging through asset records to work out which machines need logging out of Claude.

The Admin API member sign-out, in beta for Claude Enterprise, makes that search unnecessary. It takes only the member's `id` and needs a `write:members` key. With the Python SDK, which sends the beta header itself:

```python
client = anthropic.Anthropic()

user = client.beta.organization.users.sign_out("user_01AbCdEfGhIjKlMnOpQrSt")
```

The call ends all of the account's sign-in sessions on every browser and device. It also removes every browser, computer, or phone that the rep registered as trusted for sensitive actions, so he must register each one again, including those that he still has.

It is not a remote wipe. Anything already stored on the missing laptop or phone stays there.